Lars does his work on a remote build machine, using an SSH session in the Code tab of Claude Desktop. He wants to start a long test run, disconnect his laptop, and travel for the weekend without watching it.

A task in an SSH session can keep going while Desktop is disconnected, so losing the connection need not end the run. There is a limit for anyone using a Claude account, as Lars does: the task can stop when its sign-in expires. He shouldn't count on the SSH task finishing unattended.

The other option for long-running work is a cloud session, chosen under **Cloud** in the environment selector when a session starts. It runs on Anthropic-managed infrastructure by default and continues after the app closes or the computer shuts down.